The Claude Ultra plan supports longer, multi-step tasks. A subscriber can hand Claude work such as reports, spreadsheets, and presentations, and Claude keeps going on it in the background. This is one of the key benefits of Ultra, the paid plan for individual consumers that was previously named Max 20x.